**Q: Can our committed `/claude-api build-eval` eval produce its report without anyone loading the claude-api skill? I figure that means vendoring a pile of npm packages.**

It takes one file and no packages. The lite report builder, `shared/evals/report/build-report-lite.mjs`, is 15 KB and has no dependencies. Copy it from the skill into the committed eval directory, and the eval becomes fully self-contained.

```bash
cp "<base directory>/shared/evals/report/build-report-lite.mjs" <committed eval directory>/
node <committed eval directory>/build-report-lite.mjs .claude/hillclimb/<flow>/
```

Here `<base directory>` is the claude-api skill's base directory, shown when the skill loads. Without the copy, a teammate has to run a `/claude-api` command first to extract the builder before regenerating `report.html`.